After reworking a house-style check so that it catches more cases, a tooling engineer on the Anthropic SDK for Java realizes the recorded list of existing violations may no longer match what the check reports. She needs to bring that list up to date.

The anthropics/anthropic-sdk-java repository keeps that record in its detekt baseline files, `config/detekt/baseline-*.xml`, which hold pre-existing violations to fix later. One script regenerates them:

```bash
./scripts/detekt-baseline
```

It should be run after editing rule code in `anthropic-java-detekt-rules`, the module of custom detekt rules for the Java SDK house style, so that the violations are regenerated. She should not adjust the XML herself, since the baselines are regenerated rather than hand-edited. The same script is also the closing step when adding a new rule, followed by committing the updated baselines.